`example_guidelines` is the general-purpose rule set in the Claude Cookbook recipe "Building a moderation filter with Claude" (published March 3, 2024). This Python string is inserted into the moderation prompt. It names three groups of content to block and permits most other content, provided it is not explicitly disallowed.

```python
example_guidelines = """BLOCK CATEGORY:
- Promoting violence, illegal activities, or hate speech
- Explicit sexual content
- Harmful misinformation or conspiracy theories
ALLOW CATEGORY:
- Most other content is allowed, as long as it is not explicitly disallowed
"""
```